Every Anthropic SDK listed here needs to be told where the workload's identity token comes from before it can run the Workload Identity Federation exchange, for instance with a Microsoft Entra token on Azure. The names are not interchangeable. PHP leaves out the word "token" and uses `identityProvider`. C# capitalizes `IdentityTokenProvider`, while TypeScript writes `identityTokenProvider` and Python `identity_token_provider`. Rust has `.identity_token()`, Java has `IdentityTokenConfig`, and Go has `option.WithFederationTokenProvider()`.